**Plus AI MCP: PowerPoint work from inside Claude**

Plus AI MCP is a plugin listed on the Claude marketplace. It connects Claude to Plus AI, which the listing describes as "an AI agent and set of tools for professional presentation makers." With the plugin added, a user can create and edit professional PowerPoint presentations directly from Claude. The listing carries the tagline "Highest-rated MCP for professional presentation makers," which is the listing's own claim about the plugin.

The plugin's work falls into two broad areas: producing new presentations and changing ones that already exist.

On the production side, Plus AI MCP takes documents, notes and source material and turns them into decks, meaning sets of slides. The presentations it creates are native PowerPoint files in PPTX format. When the work is finished, it can be exported in two forms: as an editable PowerPoint file or as a PDF file.

On the editing side, the plugin works on existing presentations. It can change the content of slides, and it can change their layouts. It also generates four kinds of visual elements:

- charts
- tables
- diagrams
- icons

These two areas can be combined. A user might begin with a set of notes, have Plus AI MCP build a PPTX deck from them, refine the wording and layout of individual slides, add a chart or table, and then export the result as an editable PowerPoint file or a PDF.